**Turn-scoped system message: placed, cleared, kept (beta)**

A turn-scoped system message is one with `clear_at: "next_user_message"`, enabled by the Claude API beta header `mid-conversation-system-clear-at-2026-08-21`. In a tool loop it goes after the user message carrying the `tool_result` blocks. The API clears it when the next user message arrives, including one made up only of `tool_result` blocks, and Claude stops reading it. The application still keeps it unchanged in `messages`. On models with preserved thinking, removing or rewording it invalidates the thinking after it. The exception is a reminder holding something that must be removed, such as a secret.